**Q: Our team is on GitLab. Does Claude Code notice merge requests, and can I set things up with `/install-github-app`?**

Claude Code 2.1.259, released September 2, 2026, added recognition of these `glab` commands: `glab mr create`, `merge`, `close`, `reopen`, `note` and `update`. With that recognition, GitLab merge requests show as `MR !N` in the collapsed tool summary, where N is the merge request number, and the commands refresh the MR badge in the footer.

`/install-github-app` is not the route for GitLab, because it is GitHub-only. The 2.1.259 release improved the command so that, when run inside a GitLab repository, it explains this and points you to the GitLab CI/CD docs.